A plant nursery's stock assistant can run on several Claude models, and its developer is writing the function that adds extra headers to each Messages API request. She wants Claude to reason about an inventory result before it calls the supplier tool, and she wonders how many headers that takes.

The feature is interleaved thinking, Claude's reasoning between tool calls, and it has one beta header:

```text
interleaved-thinking-2025-05-14
```

This header belongs to the Messages API and is required for two models, Claude Opus 4.5 and Claude Haiku 4.5. Her function therefore needs a single branch: add the header when the model is one of those two. Both models also need extended thinking, which is deprecated, in order to interleave. For models with Available status, the Messages API has interleaved thinking on by default as part of adaptive thinking.